**How to prepare open-ended answers for a human grader**

These steps follow the human-grading example in the Claude Cookbook recipe "Building evals" (March 3, 2024), which uses the Anthropic Python SDK. A golden answer is the reference that a grader holds the model's output against.

**1. Write the prompt template.** One user message carries a fixed instruction and the question inside `<question></question>` tags.

```python
from anthropic import Anthropic

client = Anthropic()
MODEL_NAME = "claude-opus-4-8"

def build_input_prompt(question):
    user_content = f"""Please answer the following question:
<question>{question}</question>"""
    messages = [{"role": "user", "content": user_content}]
    return messages
```

**2. Define the eval.** It is a list of dictionaries, each with a `question` key and a `golden_answer` key.

```python
eval = [
    {
        "question": "Who won the super bowl in 2024 and who did they beat?",
        "golden_answer": "A correct answer states that the Kansas City Chiefs defeated the San Francisco 49ers.",
    },
]
```

**3. Collect one completion per item.** The helper calls `client.messages.create` and returns `response.content[0].text`.

```python
def get_completion(messages):
    response = client.messages.create(model=MODEL_NAME, max_tokens=2048, messages=messages)
    return response.content[0].text

outputs = [get_completion(build_input_prompt(question["question"])) for question in eval]
```

**4. Glance at the results.** Print each question together with its golden answer and Claude's output before any scoring begins.

```python
for output, question in zip(outputs, eval, strict=False):
    print(f"Question: {question['question']}\nGolden Answer: {question['golden_answer']}\nOutput: {output}\n")
```

**5. Have a person grade.** Two routes finish the job. You can judge each output against its golden answer yourself. Alternatively, you can save the outputs and the golden answers in a CSV file and hand that file to someone else who acts as the grader.